**Q: If a timecard has an obvious error, like a forgotten clock-out, will Claude just fix it when it preps payroll?**

No. The payroll-prep skill, part of Anthropic's small-business plugin in the anthropics/knowledge-work-plugins repository, tells Claude never to guess a punch (a clock-in or clock-out time), a pay rate or a classification. When hours are unknown, Claude names them with the person and the date. The skill also tells Claude not to correct an anomaly silently, even one that looks obvious, because the owner may know something Claude does not. A shift with a clock-in and no clock-out is therefore reported as unknown hours and raised to the owner as a flag, not filled in with an assumed time.